Setting, target conditions and clinical role are the three things left open by a device description as thin as "AI heart monitor." The setting might be continuous hospital monitoring or home/ambulatory use. The cardiac conditions detected might include arrhythmias, heart failure or ischemia. The role might be initial diagnosis or ongoing monitoring of conditions already known. One sample question for each point is given to Claude in the Clinical Trial Initialization Skill, part of the clinical-trial-protocol skill in Anthropic's anthropics/healthcare repository.